**Who continues the turn: your code or the SDK?**

Your code has to continue the turn if a Claude SDK tool runner hits `max_tokens` or the server timeout while automatic resuming is off, because the runner stops there. Under automatic resuming, both the thread helper and the tool runner pick the turn up on your behalf. Either way the request needs Resumable Messages, a beta feature enabled through the `resumption` parameter, which the SDK offers in the beta Messages methods.